A task that pulls from a CRM, drafts in Docs, and sends via Slack touches several tools in sequence, which suggests that a Claude Cowork plugin would help. So does explaining one workflow to Claude again in every session, and so does having a team "right way" that Claude should follow consistently. These are the three good signals for using a plugin, meaning an installable package built around a job, according to Anthropic's Claude Cowork product guide.